Right after creating a monthly reporting agent as a Claude Managed Agents deployment (beta), a developer will want proof that it works without waiting for the first firing. Triggering it by hand with `POST /v1/deployments/{id}/run` supplies that proof, since the manual run is the deployment's smoke test. To inspect the output, fetch the newest entry in `deployment_runs`, read its `session_id`, and pass that value to the Python call `files.list(scope_id=session_id)`.